An operations lead at a small lending company wants to check whether the businesses applying to her firm are real and whether anything about them looks risky, and she would like to do it from Claude. Her team already has a Middesk account.

The Middesk plugin, listed in the Claude plugin marketplace on claude.com, covers this. Its listing describes it as "Business verification, orders, and instant risk signals from Middesk, via Middesk's hosted MCP server." That gives her three things: verifying a business, placing orders with Middesk, and getting instant risk signals. All three come through an MCP server that Middesk hosts. To get started, she opens the Middesk listing in the marketplace and selects "Add to Claude," which opens in a new tab.